An agent that files tickets for a facilities team suddenly cannot reach the ticketing tool, and its stored login appears to be gone. The developer is sure that nobody deleted that login directly.

The cause may lie one level up. Vaults on the Claude API platform are workspace-scoped containers that store credentials agents use to access external tools. Archiving a vault archives its credentials with it, and permanently deleting a vault deletes its credentials with it.

The Claude Compliance API's activity feed records vault events as `platform_vault_created`, `platform_vault_updated`, `platform_vault_archived` and `platform_vault_deleted`. Credential events are `platform_vault_credential_created`, `platform_vault_credential_updated`, `platform_vault_credential_archived` and `platform_vault_credential_deleted`. He checks both levels with the `activity_types[]` filter:

```http
GET /v1/compliance/activities?activity_types[]=platform_vault_archived&activity_types[]=platform_vault_deleted&activity_types[]=platform_vault_credential_archived&activity_types[]=platform_vault_credential_deleted
```